A copy saved in the session is what Claude works from after it requests a full file from Microsoft 365. Asking for the whole file, as opposed to its extracted text alone, is available only in those Claude apps that are able to save files. The request goes through the Microsoft 365 connector, and Anthropic's Claude changelog lists the capability as "Request full Microsoft 365 files."